**Q: I've worked on a few trials, and my understanding is that the template in Anthropic's clinical-trial-protocol skill wants per-arm assumptions backed by earlier data, plus citations for the method and software. Is that correct?**

Correct. Section 9.2 (Sample Size Determination) of `FDA-Clinical-Protocol-Template.md` in anthropics/healthcare requires an assumption for each study arm. For a dichotomous outcome, that is the assumed event rate. For a continuous outcome, it is the mean and variance. These values should be justified and referenced by historical data as much as possible. The protocol must also name the statistical method used to calculate the sample size, with a reference for that method and a reference for any software that was used.